**Briefing: the full Claude Desktop app on AWS, Google Cloud, and Microsoft Foundry**

On June 22, 2026, Anthropic announced in the Claude changelog that the full Claude Desktop app was available on AWS, Google Cloud, and Microsoft Foundry. The release was labeled beta. It applies to organizations that use Claude Desktop through one of those three providers, and the changelog filed it under IT and admins, for the API account type.

*What is in the app.* These organizations get chat as well as Claude Cowork and Claude Code, and all three sit in one desktop app. Anthropic calls each of the three a surface.

*Who gets what.* Having three surfaces in one app does not mean that every person must receive all three. Chat, Claude Cowork, and Claude Code each have their own policy key, and the organization uses those keys to decide which people get which surface.

*Where the work happens.* Inference, the step in which the model processes a request and produces its response, goes through the cloud provider that the organization configures. An organization that configures Google Cloud, for example, has its inference go through Google Cloud. Conversation history follows a different path: it is stored locally.